**Q: Quick check before I configure our Zoom app: the read scope for Contact Center user templates lists just one call, and create, update and delete sit under a write scope?**

That matches the classic OAuth scopes reference in the Zoom plugin (anthropics/knowledge-work-plugins). Zoom Contact Center user templates use two scopes. `contact_center_user_template:read:admin`, described as "View all contact center user template’s details.", has Get a user template as its only associated API. `contact_center_user_template:write:admin` is associated with three APIs: Create a user template, Update a user template and Delete a user template. Get a user template appears in the read scope's list and is absent from the write scope's list.